**Two checks on plugin environment writes in Claude Code, compared**

A plugin writes the session's environment with `$.env.set`. The README of sec-default, the security mod built into Claude Code for organizations, describes two checks on that call.

| | sec-default's pins | The hold in a Cowork cloud session |
| --- | --- | --- |
| Applies | Where sec-default is seated | In a session that asks its organization for its settings, whether or not sec-default is seated |
| Binds | A person's plugin | A plugin, built in or not, including one the container's managed settings enable |
| Method | Refuses listed names and variables set in managed `env` | Permits only what the filters on every settings `env` would let a person's own settings file set there |

Model-request routing shows how the pins work. sec-default refuses a person's plugin the base URLs, provider switches, proxy and certificate names and sign-in sources, along with `CLAUDE_CODE_EXTRA_BODY` and `CLAUDE_CODE_EXTRA_METADATA`, which are merged into the request's body. The list lives in `hooks/policy/routing-variables.ts`. Some pins depend on state: AWS, Google and Azure names, with the home variables that find each cloud's sign-in, are held only while a provider switch for that cloud is on or unreadable (`hooks/policy/cloud-variables.ts`), and the home variables for an Anthropic profile only while `ANTHROPIC_BASE_URL` is set or unreadable.

The Cowork cloud hold begins from what is allowed. Every write outside the filters, proxy and certificate variables among them, is held and answered `{ deny }`. A plugin enabled by the container's managed settings gets no exemption, because the session may be able to write that file. A write or unset is also held when a settings tier above the person's sets that name: the project's, the local, a `--settings` file's or the organization's own `env`.